**Q: I hooked up Google Calendar in Claude. That covers my email too, right? I want it to dig through my inbox.**

No, email needs its own connector. The Gmail connector is the one that lets Claude search and analyze your emails. The Google Calendar connector you added does a different job: it answers questions about your meetings, attendees, and availability, and it lets Claude add, change, or delete events and respond to invitations. A connector is a link between Claude and an outside service. If you want Claude to look through your messages, use the Gmail connector. Keep using Google Calendar for questions such as "Do I have any conflicts next week?"